You can have a Claude Code session itself take on a subagent's system prompt, tool restrictions and model by making the main thread run as that subagent. Put the subagent's name in the `agent` key of a settings file. Sessions dispatched from `claude agents` take their default agent from this same key, so one value covers both cases.

```json
{
  "agent": "code-reviewer"
}
```